# Decision guide: choosing the signal for a self-improving agent (Warp team's advice)

Warp builds self-improving agents on the Claude Platform. A base skill file tells an agent how to do its task, and a scheduled improver agent proposes edits to that file. An improver needs a signal to learn from, and the Warp team's advice on picking one, published in August 2026, depends on the domain.

**Is the domain verifiable?**

- *Yes.* Build the verification harness first, and only then let the agent tune against it. The cycle is to generate a reference corpus, compare the output to the reference, fix, and repeat.
- *No.* Lean on deterministic evals against golden outputs wherever such outputs exist. Where human feedback must be used, restrict it to domain experts. The team's warning is "don't open the floodgates."

**Does the loop take in human feedback?**

Assume that some of it will be wrong, and don't let the agent accept it blindly. The Warp team names three safeguards:

1. Give the agent context to sanity-check the feedback.
2. Filter whose input counts.
3. Keep a human in the loop at either the filtering stage or the final-review stage.

**Is the question whether the whole system is improving?**

Use the global metrics that humans already eyeball. The Warp team lists time to merge, contributor count and cost, and recommends feeding these numbers back into the improver agents. For deployment, the team advises going crawl-walk-run.